When requests to a Claude model numbered 4.6 or lower, such as Claude Opus 4.6, come back from Amazon Bedrock's `bedrock-runtime` endpoint with status 400, the installed Anthropic SDK release is worth checking. The newest release applies its default API version to Bedrock traffic too, and this group of models lacks support for it on Bedrock. The version in question is `2026-10-21`.